**Organization effort limits in Claude Code**

Organization effort limits let an organization restrict the effort level, a model setting, that Claude Code uses for a given model. When such a limit takes effect, Claude Code shows `Your organization limits effort for <model>, so Claude Code is using '<level>' instead of '<level>'`. The first `<level>` is the one actually in use, and the second is the one it replaced. The error `API Error: 400 Invalid effort level` falls under organization effort limits as well.